# Questions and answers on sources in Enterprise Search

**What kinds of sources does Anthropic's Enterprise Search plugin describe?**
Its `source-management` skill lists six categories, each under a placeholder name. Message search is available in both `~~chat` and `~~email`; chat adds reading channels and threads, and email adds reading individual emails. `~~cloud storage` can search files and fetch document contents. Task search and typeahead search belong to `~~project tracker`. Records including accounts, contacts and opportunities are queried through `~~CRM`. Semantic and keyword search come from `~~knowledge base`.

**Is the plugin limited to those six?**
No. It works with any MCP-connected source, that is, any tool made available through an MCP server. A user adds the server configuration to `.mcp.json` and authenticates if required. The search and digest commands then detect and include the addition automatically, based on the tools available.

**Which sources carry the most weight when a question fits no clear type?**
The skill's default puts chat first, calling it highest volume and most real-time, and email second for formal communications. Cloud storage, the wiki or knowledge base, and the task tracker take the next three places. CRM is last.

**How does the skill tell Claude to avoid rate limits while querying several sources?**
It advises cutting unnecessary API calls by first considering whether a source is likely to have relevant results. It prefers targeted queries to broad scans when possible. For digests, it recommends batching requests where the API supports this. Under the label "Cache awareness", it says that a query that was just run should not be repeated immediately.